An astronomy-club app that answers stargazing questions with Claude creates its AWS resources through home-grown scripts. Its developer is tempted to write the policies for Anthropic's roles from scratch.

For customer-owned storage on Amazon S3, under Enterprise Frontier Safeguards (EFS, in beta), hand-built IAM roles are copied, not composed. The CloudFormation template from the Claude Console's **Create in AWS** step supplies each role's whole trust policy and its permissions. For the `transcripts` and `review` roles, the permissions sit in `TranscriptsRolePolicy` and `ReviewRolePolicy`.

Each copy then gets limited edits. In the trust policy, the developer sets the external ID to the value shown under **Your own tooling** and alters nothing else. In the permissions, the template's references become the app's own values, including its region and its KMS key's ARN. **Test setup** doesn't read these policies, so the developer compares them with the template.